A platform engineer sees paired entries in her LLM gateway's logs for Claude Desktop: a `422`, then the same request succeeding. That pattern fits Auto mode falling back from the model provider's review of Claude's actions to Claude Code's built-in safety check. Until that check ends on February 16, 2027, it takes over, with a card or notice, in three cases:

* No result comes back.
* The provider answers that it doesn't run the review or has turned it off.
* The request gets a `400`, `403`, `422`, or a `500` or `502` whose response has no `request-id` header, and then succeeds when the session resends it without asking for the review.

If Anthropic ended the check early for her organization, it doesn't take over in Code sessions when no result comes back or when the gateway or provider refuses the review request.